**Q: Shouldn't prompt examples be clean, typical cases? I left the weird inputs out so they wouldn't throw Claude off.**

Put one back in. An unusual message is worth including, because an example can show Claude what to do with a hard case. In a Claude Platform app that answers customer reviews, a review that says only "Meh." is such a case. This example, wrapped in `<example>` tags, shows how a coffee roaster named Sam replies to it:

```text
<example>
Product: House Espresso, ground
Rating: 3 out of 5
Review: Meh.

Fair enough. Tell me how you brew it and I'll point you at a better bag.
Sam
</example>
```

Include it alongside more ordinary messages such as a complaint, a compliment, and a question.